**Will the agent actually pick up the skill?**

Well-written skill content helps a Claude app only if the model finds and uses it. An eval that pastes the skill into the system prompt cannot reveal that, although it remains a valid test of the content itself. To cover finding and using as well, the eval must load the skill through the app's real skill-discovery path. The `/claude-api hillclimb` workflow asks the user which of the two measurements is wanted, then checks that the runner is wired the same way.